A developer who wants Claude's help with software development, finding their way around a codebase or git workflows, and who would rather not leave the terminal and the development tools already in use, is served by Claude Code. This agentic coding tool takes instructions in natural language, runs commands, and carries whole development workflows with an understanding of the project's code. The command line is one place it runs; an IDE, a browser and Slack are the others.